Engineers at a robotics firm keep submitting write-ups of ideas they think are new. The company's IP counsel has a stack of twenty and wants a consistent first look at each before spending more time on any of them.

The IP Counsel Plugin in Anthropic's claude-for-legal repository handles such a write-up, called an invention disclosure, with this command:

```
/ip-legal:invention-intake [disclosure]
```

It gives the disclosure a first-pass screen on six points: novelty, obviousness, §101, bar dates, detectability and strategic value. Counsel passes a disclosure as the argument and can repeat the command through the stack, so each idea is looked at against the same six points. The result is an initial screen and, like every output of the plugin, a draft for attorney review. The plugin does not go on to draft patent claims, which it leaves to a patent agent or patent attorney.